# How to switch a Slack workspace from the earlier Claude in Slack to Claude Tag

These steps are for admins whose organization used the earlier per-user Claude in Slack app. In the settings that app is the Legacy version, and Claude Tag is the New version.

**Before you start.** Check whether the procedure applies. A Team plan organization that has the single **Respond in channels** switch has no **Claude Tag version** controls, so it has nothing to migrate.

1. **Pair the workspace.** Open `claude.ai/admin-settings/claude-tag`. Run setup if the workspace isn't paired with your Claude organization. If it is paired, it is already on Claude Tag. After pairing, channels and the DMs of linked users answer with the New version by default, and you don't need to act channel by channel.
2. **Look for leftovers.** Go to **Claude's access > Channels** and read the **Changes from defaults** column. Any workspace or channel set to Legacy shows **legacy Claude in Slack** there. Open each one, go to its **Advanced** tab, and set **Claude Tag version** to **New**.
3. **Check the Slack page separately.** The **Slack** row never displays that marker, so the list alone can't tell you its state. Open **Claude's access > Channels > Slack**, and if its **Advanced** tab shows **Legacy (disabled)** for **Claude Tag version**, change it to **New**.

**Confirm the result.** Three things should be true:

* The workspace is listed under **Connected workspaces** on the **Slack** page.
* The **Slack** page's **Claude Tag version** reads **New**.
* No row on the **Channels** tab shows **legacy Claude in Slack**.